**Why `https://example.com` and `example.com:443` both fail**

The first value carries a scheme and the second carries a port, and a web tool domain list in Claude Managed Agents accepts neither. Writing `example.com` fixes both. Embedded credentials, stray whitespace and a label with a leading or trailing hyphen, such as `-docs.example.com`, are refused too. What passes is a registrable domain or one of its subdomains, spelled with dots, underscores, hyphens, digits and ASCII letters. With the `managed-agents-2026-04-01` beta header, this format governs the hostnames placed in `allowed_domains` or `blocked_domains` on `web_search` and `web_fetch`.